**Q: One escalation threshold in my Claude for Legal setup is wrong. I figure I have to redo the whole interview, and that a plugin update would wipe a manual edit anyway. True?**

Neither part is true. The practice profile, the file that the setup interview writes and the other skills read, can be edited directly for small fixes such as a wrong escalation threshold, a new integration or a policy update. It survives plugin updates and lives here:

```
~/.claude/plugins/config/claude-for-legal/<plugin>/CLAUDE.md
```

Save the full re-interview for when your practice shifts materially, for example a new jurisdiction, a new CLM (contract lifecycle management system) or a new policy. In that case, run `/<plugin>:cold-start-interview` again.